**Do I have to pick Manual again every time I open a new Claude conversation? And am I stuck with my choice once a task is running?**

No on both counts. Claude's permission mode, which controls when Claude asks you before it acts, can be changed at any time. It applies to the whole conversation, not to a single message.

For new conversations, the starting mode depends on what you did before. If you last chose Manual in a browser or app, new conversations there keep starting in Manual. If you haven't chosen a mode, they start in the default. Auto can be the default on Pro, Max, Ultra, and Team plans, while Manual is the default on Enterprise plans, except in the Cowork side panel in Chrome.